Before an organization with a zero data retention (ZDR) arrangement moves from Claude Opus 5.5 to Claude Opus 5.6, it should look up the model-specific data retention requirements. The same check applies to anyone using a cloud platform. A configuration that falls short gets a 400 error from the Claude API. The reason is 30-day data retention, which Opus 5.6 and Claude Fable 5.2 require unless the organization is one of those that qualify for ZDR with them. Opus 5.5, Sonnet 5.6, Sonnet 5.5, Haiku 5.5 and Haiku 4.5 have no such requirement.